# Worked example: trying the Simple Chat App, then being asked to share it

Priya wants to see a chat application built with the Claude Agent SDK, so she picks the Simple Chat App from the anthropics/claude-agent-sdk-demos repository.

She first confirms that her machine meets the two requirements. Her Node.js version is 18 or newer, which satisfies the Node.js 18+ prerequisite. The other requirement is Claude Agent SDK credentials, which she provides by setting the `ANTHROPIC_API_KEY` environment variable.

From the `simple-chatapp` folder, she runs the install command and then the start command:

```bash
npm install
npm run dev
```

Priya does not have to launch the server and the interface one at a time, because `npm run dev` starts the backend and the frontend together. She opens http://localhost:5173 and begins chatting.

A teammate then asks whether the app could be deployed as it is for the whole department, with each person seeing only their own conversations. Priya says that it could not. The demo has no user authentication or authorization, which means that anyone can access any chat. Keeping each person's chats to themselves would require adding authentication and authorization first, one of the changes recommended for production use.

She offers to walk her teammate through the local setup instead: Node.js 18+, the `ANTHROPIC_API_KEY` variable, and the same two npm commands.